Noor is the only IT person at a twelve-person analytics shop. A colleague told her she has to create a Claude Code settings file with a special merge key, or the desktop app's restrictions won't reach coding sessions. She has never deployed any Claude Code settings.

In her case no such file is needed. For Code, the embedded Claude Code interface in Claude Desktop on third-party (3P), Claude Desktop's policy applies automatically when a session has none of Claude Code's four managed sources: a `managed-settings.json` file, an OS configuration profile for Claude Code, a Windows registry policy under `HKLM\SOFTWARE\Policies\ClaudeCode`, or server-managed settings, which come into play with the Claude API as the inference provider. Without those, she doesn't need to set `parentSettingsBehavior`. The key becomes relevant if one of these sources appears later, because Claude Code then ignores Claude Desktop's managed policy by default.